**Gateway wants a client cert. Which Claude Code env vars?**

Claude Code has three variables for client certificate authentication, also called mutual TLS or mTLS:

```bash
# Client certificate for authentication
export CLAUDE_CODE_CLIENT_CERT=/path/to/client-cert.pem

# Client private key
export CLAUDE_CODE_CLIENT_KEY=/path/to/client-key.pem

# Optional: Passphrase for encrypted private key
export CLAUDE_CODE_CLIENT_KEY_PASSPHRASE="your-passphrase"
```

`CLAUDE_CODE_CLIENT_CERT` holds the path to the certificate, and `CLAUDE_CODE_CLIENT_KEY` holds the path to its private key. The third, `CLAUDE_CODE_CLIENT_KEY_PASSPHRASE`, is optional and is for a private key that is encrypted. Export them before launching Claude Code, which reads shell variables once at startup. In an Anthropic-hosted cloud session, all three are ignored when they come from a settings file `env` block.